Luis owns a driving school and is offering a job to a new instructor. He wants to be sure the signing spot lands in the right place on the letter, and he wants to check it himself.

The last steps of the DocuSign flow in the job-post-builder skill, from Anthropic's Small Business plugin, give him that check. Claude is told to place two fields, a Signature field and a Date Signed field, on the candidate acceptance line at the bottom of the offer letter. It then saves the envelope as a draft and does not send it.

Claude hands Luis the draft link and asks him to review the signature placement and confirm in the conversation when he is ready to send. The skill holds at the draft because an offer letter that reaches a candidate before the owner has read it is not recoverable.